A complete batch script for the Claude Message Batches API has to describe requests, talk to the API, and sleep while the work proceeds. In Python those jobs call for two SDK types from different modules, the `anthropic` package itself, and the `time` module. Note that only one of the two type paths includes `messages` as a segment. After the imports, the script builds its client with `anthropic.Anthropic()`.

```python
import time  # for time.sleep while polling
import anthropic
from anthropic.types.messages.batch_create_params import Request
from anthropic.types.message_create_params import MessageCreateParamsNonStreaming

client = anthropic.Anthropic()
```